Both forms of Claude Models on Google Cloud, the Anthropic-managed one and the Google-managed one, can return several tool calls in a single response. So can Amazon Bedrock, Amazon Bedrock (bedrock-runtime), Claude Platform on AWS, Microsoft Foundry and the Claude API itself. The feature behind this is parallel tool use, and its status on every one of these platforms is stable.